**`Agents` and `Agents.Versions` in Go, with Python and TypeScript equivalents**

`client.Beta.Agents` is the Go entry point for agents in Claude Managed Agents (beta). It has five methods, and none of them deletes an agent. Archiving is permanent: the agent turns read-only, new sessions cannot reference it, and no unarchive exists. A nested `Versions` resource lists an agent's versions.

| Go (`client.Beta.*`) | Python / TypeScript (`client.beta.*`) |
| --- | --- |
| `Agents.New` | `agents.create` |
| `Agents.Get` | `agents.retrieve` |
| `Agents.Update` | `agents.update` |
| `Agents.List` | `agents.list` |
| `Agents.Archive` | `agents.archive` |
| `Agents.Versions.List` | `agents.versions.list` |